An IT administrator named Kwame supports a studio with Macs for designers, Linux workstations for backend developers and a few Windows laptops. Before he rolls out Claude Code, he wants to know where each machine will keep people's login secrets and what protects them.

Claude Code's credential storage depends on the operating system. On macOS, API keys and tokens go into the Keychain when it is available. On Linux, they are kept in a file with mode `0600`. On Windows, they are kept in a file that inherits the access controls of the user profile directory.

For Kwame, the Windows case deserves a look, because the credential file takes on whatever access controls the profile directory has. The macOS case carries a condition as well: Keychain storage applies only when the Keychain is available.